**Q: A `Client` element inside my Claude Code mod's pane failed. Do I get a chance to draw the pane without it?**

Yes, as long as your mod handles the `ui.fault` event. When a `Client` fails in a render site (a place where a mod draws, such as a pane or the band above the prompt), Claude Code waits for your `ui.fault` hooks to return and then runs your `ui.render` hook one more time. During that extra run, your hook can leave the failed `Client` out of what it returns. Claude Code triggers this redraw itself, so you don't have to request it, but it depends on your mod handling `ui.fault`.